**New to deployment here. My protected MCP server only speaks plain HTTP. Can clients connect to it like that, or do I need something in front?**

Clients must reach a deployed, protected Model Context Protocol (MCP) server over HTTPS. A server that serves plain HTTP, as the MCP authorization tutorial's examples do, should sit behind a reverse proxy or load balancer. That proxy has two jobs: it terminates TLS, and it keeps the original `Host` header when it forwards requests.

If the proxy runs on the same machine as your MCP server, leave the server listening on localhost. Of the network settings, change only the hosts and browser origins that the server accepts. That step is needed because the tutorial's examples reject requests whose `Host` header is anything other than localhost.